Reading an update response won't reveal everything that governs Claude in a Slack channel. Only values saved on the channel itself are included, and those passed down from the workspace or the organization's defaults are left out. A missing value in the response therefore doesn't rule out an inherited one. The object in question is the channel returned by `slack_channels.update` in the Claude Tag API, a beta for Claude Enterprise organizations only. In Python:

```python
client = anthropic.Anthropic()

channel = client.beta.organization.claude_tag.slack_channels.update(
    "slch_011CZkZmRt4vNq8sHbYw2KdX",
    settings={"enabled": False},
)

print(channel.settings.enabled)
```